A product designer has tried chat assistants and doubts they can run a process with several steps, questions for the user and live data. She asks what would make one feel different.

Nick Benyo, Software Engineer on Jamf's Enterprise AI and Automation team, told Anthropic that Claude Cowork clicked for his team when "It stopped feeling like a chatbot and started feeling like a lightweight app framework." He named three pieces. A Claude skill, a reusable workflow built by the team, can show a visible checklist that tracks progress through a multi-step process. The ask-question feature pauses and waits for real input. MCP integrations, whose calls are visible on the side, show up "almost like a heads-up display." Benyo said each piece is useful alone, but together they give structure, interactivity and live context in one place.